**I'm new to this and about to turn on the hostname allowlist for my Claude Managed Agents sandboxes on GKE. What belongs on the list?**

You're describing the `fqdnGke` egress mode of the `cma-sandboxes` Helm chart, which is available on GKE with Dataplane V2 (Managed Agents is in beta). It limits a sandbox to port 443 on the hosts in `egress.fqdnGke.hosts`, so that list needs two kinds of entries.

First, keep `api.anthropic.com`. The one exception is a setup in which your sandboxes call the Claude API through a proxy. Second, add every host that your agents' commands need. If an agent runs `curl` against a service, for example, that service's hostname has to be listed for the connection to be allowed.